Moving a Claude browser agent from a hand-written loop to the SDK's built-in one doesn't change what Claude reads about skipped actions. In a manual loop over the beta browser toolset (Anthropic Python or TypeScript SDK), your code builds an error result for each call that follows a failure. It holds `is_error`, the `toolset_name` of that call, and the exact sentence "Not executed: an earlier action in this turn failed." The component that produces an identical reply on your behalf is the tool runner.